**One delegation level, and how handoffs are routed**

Only one level of delegation is supported by `callable_agents`, the subagent delegation capability that the Claude for Legal README labels a Research Preview. For passing work from one agent to another, the project shows a pattern in which `handoff_request` events travel through an orchestration layer that the user runs. The reference event loop demonstrating that routing is the file `scripts/orchestrate.py`.